**Self-test: naming the events of a Claude API stream**

A streamed Claude API response is made of events, and in the Python SDK each one is identified by `event.type`. Cover the answers and name the event for each clue.

1. *It fires once, before the rest, and contains message metadata.* Answer: `message_start`.
2. *It fires when Claude begins a tool_use block.* Answer: `content_block_start`. The same event marks the start of a text block.
3. *It repeats for every token or chunk.* Answer: `content_block_delta`, the carrier of incremental content.
4. *It says that one block is done, without speaking for the whole message.* Answer: `content_block_stop`.
5. *It holds `stop_reason` along with usage.* Answer: `message_delta`, the event for message-level updates.
6. *It fires once, at the very end.* Answer: `message_stop`, which signals a complete message.

**Sorting question.** Split the six names into two groups of three. The message-level group is `message_start`, `message_delta` and `message_stop`. The content-block group is `content_block_start`, `content_block_delta` and `content_block_stop`.

**Trick question.** A colleague checks `message_stop` to learn why a reply ended. What should change? The check should move to `message_delta`, since that is where the `stop_reason` is delivered.

**Application question.** A program has displayed many `content_block_delta` updates when its stream is interrupted. May it assume that it holds the full reply? It may not. An interrupted stream can leave incomplete content, and the consuming code needs a way to handle a partial response.